# Questions before adopting Claude's parallel tool calls

**What does the feature do?**
It lets Claude ask for more than one tool in a single response. Each request is a `tool_use` block, several of them can share one assistant turn, and the response reports `tool_use` as its `stop_reason`.

**Does an application have to opt in?**
No. Calling multiple tools at once is the default, so code that supplies tools should be ready for more than one block.

**Which model IDs support it?**

- Haiku: `claude-haiku-5-5`, `claude-haiku-4-5-20251001`
- Sonnet: `claude-sonnet-5-6`, `claude-sonnet-5-5`, `claude-sonnet-5`, `claude-sonnet-4-6`
- Opus: `claude-opus-5-6`, `claude-opus-5-5`, `claude-opus-5`, `claude-opus-4-8`, `claude-opus-4-7`, `claude-opus-4-6`, `claude-opus-4-5-20251101`
- Fable: `claude-fable-5-2`, `claude-fable-5-1`, `claude-fable-5`
- Mythos: `claude-mythos-5-2`, `claude-mythos-5-1`, `claude-mythos-5`, `claude-mythos-preview`

**Is it a beta on any cloud?**
Its status is stable on each supported platform: the Claude API, Microsoft Foundry, Claude Platform on AWS, Amazon Bedrock and its bedrock-runtime variant, and Claude Models on Google Cloud in the Anthropic managed and the Google managed offerings.

**How much handling code does a team need to write?**
For most applications, none. The SDK's Tool Runner processes responses that contain multiple tool calls and formats the results that go back to Claude, and it is the recommended starting point.

**When is hand-written handling worth it?**
A manual loop suits cases that need direct control over how the calls run. Custom batching, a particular ordering, and the application's own error handling are the typical reasons.